To save time, an administrator at a retail chain plans to reuse the Tavily key from the company's storefront project for every laptop that runs Claude Desktop on third-party (3P). The built-in web search gets its key from `headersHelper`, an executable that prints the auth header.

If that helper returns one shared hosted-vendor key, the same key is on every device, and a local user can extract it. He should take a key from a vendor account or team kept for Claude Desktop alone, so that the exposure is limited to billing abuse on that key.

For regulated environments, there are further measures: set spend caps and rotate the key on a schedule, or have `headersHelper` fetch a per-user key. Tavily and Exa support per-user or per-team keys, as described in their key-management docs.